A partner at a small consulting firm spots a paragraph in capital letters in a software contract. It limits what the vendor would owe if something went wrong, and she wonders whether it is serious.

The worked SaaS example for the contract-review skill in Anthropic's Small Business plugin treats such a clause as a red flag, meaning push back before signing. The quoted clause says the vendor's liability cannot exceed "THE AMOUNTS ACTUALLY PAID BY CUSTOMER IN THE THREE (3) MONTHS PRECEDING THE CLAIM." On the example's USD 2,400/year contract, three months of fees comes to USD 600. If a vendor data breach exposes client data, the customer's recovery stops at that amount regardless of actual damages. The example calls this inadequate for a consulting firm handling client information. The review is not legal advice.